The Jetpost plugin for Claude includes a way to share any note by email. Its Claude marketplace listing says that a user can email anyone, "even people who aren't on Jetpost yet." The readers it has in mind are clients, partners and new hires, who can read the emailed note without an account. One sample request in the listing is "Email this summary to sarah@company.com."